A Git host on a sandbox's list of reachable hosts accepts uploads, which makes it a place where sandbox code can send data. The same goes for any listed host that takes uploads, so in self-hosted Claude Managed Agents on Kubernetes the list should contain only what the agents' commands need. `api.anthropic.com` doesn't qualify: the sandboxes have no need for it, and code that brings its own Developer API key can move data out that way. Restricting sandboxes to listed hosts is done with `egress.mode: gateway` in `cma-values.yaml`.